**Will every file that mentions a Claude model name get treated the same way?**

*Model IDs are scattered around our codebase: some in API calls, some in a file that defines models, some as plain strings. A few are constants like `Model.CLAUDE_OPUS_4_8`.*

They're sorted first. Before editing, `/claude-api migrate`, the `claude-api` skill's subcommand for moving to a newer Claude model, classifies each file as a caller, a model definer or an opaque string reference. It then swaps model IDs across all of the skill's supported languages: Python, TypeScript, C#, Go, Java, PHP, Ruby and cURL. Typed SDK constants are part of the swap, so your example can become:

```text
Model.CLAUDE_OPUS_4_8 → Model.CLAUDE_OPUS_5_5
```